**Q: I've written my own `SessionStore` class for the TypeScript Claude Agent SDK. What's the wiring for running the conformance harness against it in Vitest?**

Vendor `conformance.ts` from the SDK repository's `examples/session-stores/shared/` directory, then call `runSessionStoreConformance` inside a `describe` block with a factory and your runner's `test` function:

```typescript
import { describe, test } from 'vitest'
import { foldSessionSummary } from '@anthropic-ai/claude-agent-sdk'
import { runSessionStoreConformance } from './conformance.ts'

describe('MyStore', () => {
  runSessionStoreConformance(async () => new MyStore(/* fresh isolated state */), {
    test,
    foldSessionSummary,
  })
})
```

The factory must hand back a fresh, isolated store every time it is called, for example by using a unique table name, key prefix or bucket prefix. Returning one shared instance breaks that requirement. `foldSessionSummary` comes from the SDK package, and you need it only if your store implements the optional `listSessionSummaries` method.